**Q: How would I get the S&P Global Plugin's skills into ChatGPT, and does it matter which way I pick?**

The plugin's README, in the anthropics/financial-services repository, gives three ways to load the skills, which are markdown files. You can paste the skill content into Custom Instructions, found under Settings → Customize ChatGPT. You can upload it as a knowledge file within a Project. You can also add it to a Custom GPT's configuration. The choice affects scope: custom instructions apply globally across sessions, while Project-level files limit the context to a specific workflow.